**Question: Writing an end-of-job teardown. Which threads can be archived as they are, and which need prep?**

For a Claude Managed Agents (beta) multiagent session, archiving requires an idle thread, which gives your teardown three cases:

- **Idle threads** can be archived directly. This includes a thread at `requires_action`, parked on a pending tool call, because that state counts as idle.
- **Running threads** are the only ones that need an interrupt first. Send `user.interrupt` with the thread's `session_thread_id`, then archive it once it is idle.
- **Threads that belong to a dynamic workflow run** are the exception to the rule. They can't be archived while their run is open.

A subagent left waiting on an unanswered approval therefore needs no interrupt step, unless it is part of an open workflow run.